The value `2026-10-21` shows up in every sample curl request for deleting an external key config through the Claude API's beta organization endpoint `DELETE /v1/organizations/external_keys/{external_key_id}`, known as Delete External Key. That date is sent in the header named `anthropic-version`. The header takes a string, and the endpoint marks it as optional, so it is not a required part of the request.